Anthropic's tip for sequential workflows, which pass work through agents in a fixed order, is to try the pipeline first as a single agent with the steps written into the prompt. If that is good enough, the problem is solved without additional complexity. The advice, from Anthropic's March 2026 article on agent workflow patterns, is to split into a multi-step workflow only when a single agent can't handle the task reliably.